The policy-monitor skill, which ships in the privacy-legal plugin of Anthropic's claude-for-legal GitHub repository, includes a check for FERPA footprints, which apply to a school or a school service provider. In that case the sweep diffs practice against the annual directory-information / rights notice (34 C.F.R. § 99.37). It flags outputs implying new disclosure categories to service providers under the school-official exception, new directory-information elements, or changes that implicate parental-consent flow-through.